**A rewind fails after resuming, although the first session had checkpointing on**

An application enables file checkpointing for an agent run, resumes that session later with only a session ID, and gets "File rewinding is not enabled" when it tries to restore files. The Claude Agent SDK goes by the options of the session that performs the rewind, so the resumed one needs `enableFileCheckpointing: true` in TypeScript or `enable_file_checkpointing=True` in Python. This TypeScript query sets it alongside `resume`:

```typescript
const rewindQuery = query({
  prompt: "",
  options: { enableFileCheckpointing: true, resume: sessionId }
});
```